**Q: I filtered my `CronList` results with `job.durable === true` to find saved jobs and got nothing, even though jobs are on disk. Why?**

That filter can't match them. In the Claude TypeScript Agent SDK, jobs that `CronList` reads from disk omit the `durable` field, while a session-only job carries `durable: false`. Test for false instead:

```typescript
const sessionOnly = output.jobs.filter((job) => job.durable === false);
const fromDisk = output.jobs.filter((job) => job.durable === undefined);
```

Here `output` is the `CronListOutput` returned by the tool. Its `jobs` array covers durable jobs from `.claude/scheduled_tasks.json` together with session-only jobs from the current session. Every job has `id`, `cron`, `humanSchedule` and `prompt`, and the optional fields are `recurring`, `durable` and `nextFireAt`.